Unified Claude, when it is on in Claude Desktop on third-party (3P), makes a conversation started from the home screen a task on every device that can run tasks. From Claude Desktop 20.3155.0, that includes devices that can't run Claude's virtual machine. From Claude Desktop 20.10192.0, it also includes Windows devices with the legacy `.exe` install.